**Q: Everything on AWS streams with EventStream, doesn't it? I was planning to reuse my Bedrock stream parser for Claude Platform on AWS.**

That depends on which parser you have. Claude Platform on AWS streams responses with SSE (server-sent events), the same format as the first-party Claude API. AWS EventStream is what Amazon Bedrock's `bedrock-runtime` integration uses, the one with the InvokeModel and Converse APIs.

If your parser was built for `bedrock-runtime`, it expects EventStream, so replace it with SSE handling as part of the migration. Bedrock's other Claude integration, `bedrock-mantle`, already streams with SSE. A client coming from there sees no change in streaming format, although its base URL, SigV4 service name, model IDs and headers still need updating.